An IT administrator at a marketing firm switched on every custom instruction set that any team had requested, about 70 in all. Staff now report that Claude seems slow and that answers have slipped.

Too many skills enabled simultaneously is one cause of large context issues, according to Anthropic's "The Complete Guide to Building Skills for Claude," whose listed symptom is a skill that seems slow or responses that are degraded. Its solution is to reduce enabled skills, in three parts:

- Evaluate whether more than 20–50 skills are enabled simultaneously.
- Recommend selective enablement.
- Consider skill "packs" for related capabilities.

With about 70 enabled, the administrator is above that range, so an evaluation is due. She recommends that each team enable skills selectively, and she looks at grouping related ones, such as those for campaign reporting, into a pack.